Fatima leaves a Claude Code skill looping in the background to tidy flaky tests while she attends meetings. She returns to find the work paused on a question that Claude posed to her an hour earlier.

Adding `disallowed-tools` to the skill's `SKILL.md` frontmatter addresses this. Claude Code denies calls to the listed tools while the skill is active, and the value can be a space- or comma-separated string or a YAML list.

```yaml
---
name: fix-flaky-tests
description: Repair flaky tests without supervision
disallowed-tools: AskUserQuestion
---
```

The restriction has limits. Without `context: fork`, the setting that runs a skill in a forked subagent, it applies to calls Claude makes after Fatima or Claude invokes the skill, for the rest of that turn. Like deny rules, it can't block the `EndConversation` tool while any other tool remains.